A pilot project has ended at an engineering consultancy, and Yusuf wants to clear out the access setup he built for it. He worries that people who still need Claude Code for other work will lose it.

His organization is on a Claude Enterprise plan, and the setup is a custom role. To remove it, he goes to Organization settings > Roles, clicks the menu button on that role, and selects "Delete role." Deleting removes the role's permissions from every group it was assigned to. Members of those groups lose what the role granted, unless another role in their chain also grants it.

An engineer who also belongs to a group whose role includes Claude Code therefore keeps it. An analyst who had Claude Code only through the pilot role loses it, so Yusuf should first grant it through another role if she still needs it.